The CSV exports of an organization's Analytics page in Claude for Government had some names changed in release 2026.12.16.1, a change marked as breaking. In the **Credit burndown** file, `spend_usd` became `account_spend_usd`. In `export_info.csv`, `credit_from` became `credit_burndown_from` and `credit_to` became `credit_burndown_to`. The file name of the **Credit top-ups** download switched from a date range to a single date.

```text
Credit burndown file:  spend_usd    ->  account_spend_usd
export_info.csv:       credit_from  ->  credit_burndown_from
export_info.csv:       credit_to    ->  credit_burndown_to
```